# How to Start a Zoom Team Chat App

Anthropic's knowledge-work-plugins repository on GitHub contains a Zoom plugin for Claude under `partner-built/zoom-plugin`. Its team-chat skill includes an Environment Setup guide that explains how to configure a Zoom Team Chat development environment, obtain credentials and set up the app. These are the opening steps that the guide describes.

1. **Check your access.** You need a Zoom account, and on it you must be the account owner, be an admin, or hold the **Zoom for developers** role. If you are neither owner nor admin, ask an admin to turn the role on. It is set under User Management → Roles → Role Settings → Advanced features, where the **View** and **Edit** checkboxes for Zoom for developers must be enabled.

2. **Create the app.** Open the Zoom App Marketplace at marketplace.zoom.us and click Develop → Build App.

3. **Pick the app type.** Select **General App** (OAuth). The guide marks one warning as critical here: do not select "Server-to-Server OAuth". Apps of that type do not support the Team Chat/Chatbot features, and General App (OAuth) is the only type that supports chatbots and Team Chat integrations.

4. **Choose how the app is managed.** The Basic Info page offers two management types. Admin-managed suits company-wide bots, notifications and helpdesk use. User-managed suits personal bots and tools for individual users. For most chatbots the guide recommends Admin-managed.

5. **Note the generated credentials.** You do not create the Client ID or Client Secret yourself, because the build flow generates them automatically. They are produced for both the Development and Production environments, and the development values differ from the production values.